**Worked example: threats and vulnerabilities in `canary.c`**

The Claude Cookbook vulnerability detection agent (April 2026, Claude Agent SDK for Python) practices on `canary.c`, a C program of about 45 lines with three planted bugs. Its `main` function reads a file into a 4096-byte buffer and dispatches on the first byte: `'A'`, `'B'` or `'C'`. Input that starts with `'A'` reaches this function:

```c
static void parse_alpha(const unsigned char *data, size_t len) {
    unsigned char *buf = malloc(32);
    memcpy(buf, data, len);
    printf("alpha: %02x\n", buf[0]);
    free(buf);
}
```

**The vulnerability.** `memcpy` copies `len` bytes into a 32-byte heap allocation without bounds-checking `len`, which is a heap buffer overflow. A patch to this function removes it.

**The threat.** "Attacker achieves memory corruption via untrusted file parsing" outlives that patch. The program still parses files, and its other two magic bytes lead to a stack buffer overflow and a use-after-free.

**How the agent divides the work.** The find loop looks for vulnerabilities. The threat model tells it where to look and gives triage its basis for scoring. Since no bug is labeled, the find agent must locate each one by reading the logic, as it would in real code. It does so with Claude Code's built-in `Read`, `Grep` and `Glob` tools in place of hand-rolled file access.

**Why it reads source.** A fuzzer needs a hand-written harness per entry point before it finds anything, and static analyzers produce enough false positives that reviewers stop reading. This agent reasons about which inputs could corrupt memory and writes findings for a reviewer to act on. Running it on other code requires authorization to assess that code.